A packaged local MCP server can state which Claude Desktop versions and which operating-system platforms it supports. The sample manifest in Anthropic's build-mcpb skill, part of the mcp-server-dev plugin, does so with `"claude_desktop": ">=1.0.0"` for the version range and `"platforms": ["darwin", "win32", "linux"]` for the platform list. Both keys sit inside the top-level `compatibility` block of the MCPB manifest.